**I set a project tag twenty minutes ago and the spend report hasn't moved. Also, some usage never seems to get tagged. Bug?**

Both can be expected behavior for Claude Enterprise project tags, the labels such as `cost_code` that you put on claude.ai projects in claude.ai or through the beta Admin API. A change can take some hours to reach usage and cost reports, so twenty minutes may simply be too soon.

As for coverage, some usage has no project at all. A project's tags count only for usage inside that project, and only in some Claude products. The Claude Help Center article "Track spend by cost code with project tags" is the place to check which products count.